The consent tracking overlay in the corporate-legal plugin's `material-contract-schedule` skill (repository anthropics/claude-for-legal) is an internal table that records which scheduled Material Contracts need consent. Its template has six columns and one sample row, in which CoC stands for change of control:

```markdown
| Schedule # | Counterparty | Consent required | Status | Owner | Due |
|---|---|---|---|---|---|
| 3.X(a)(1) | [name] | Yes — CoC §12.2 | Requested | [name] | [date] |
```

Once filled in, the table feeds `closing-checklist`.